Study Participation Data, meaning the responses, metadata, and account data gathered by Anthropic's research survey tool Anthropic Interviewer, may be subject to participant rights such as the right to access or delete it. Whether a person has these rights depends on where they live. For sessions completed on or after September 29, 2026, participants can learn about the rights and how to exercise them in Anthropic's Privacy Policy, or they can contact Anthropic.